"End EFS for a customer" is the offboarding topic for Enterprise Frontier Safeguards (EFS) for customer traffic (beta), the feature that stores customers' Claude safety data in a bucket held by a platform or its customer. It covers three actions: moving the customer's traffic, removing the mark that flags the customer as eligible, or deleting the customer's user profile. A user profile is the API record that lets Anthropic tell that customer's requests apart from others.